**Eligibility for the Claude Tag API comes in two layers**

The Claude Tag API, a beta for configuring and auditing Claude Tag (Claude working as a teammate in Slack), is open to Claude Enterprise organizations and to no one else. Within that group a second condition applies. An Enterprise organization that runs under a restricted compliance configuration, for example zero data retention, may send `GET` and `DELETE` requests only. Each request needs the beta header value `experimental-claude-tag-2026-10-21`, which the SDK and the `ant` CLI add on their own.